Sign Out User (`POST /v1/organizations/users/{user_id}/sign_out`), a beta Organization endpoint of the Claude API, affects more than browser-style sign-in sessions. It also ends the OAuth tokens that were issued to the member for this organization. As a result, apps such as Claude Code have to sign in again. The member is not removed from the organization by this call.